A toy maker's database has a column called `is_final`, which the developer flips to true once a month's Claude cost rows sum to the overall total. The sum is a useful check on completeness, but it says nothing about whether the numbers will hold.

In the Usage and Cost Analytics API, a past month's total for a claude.ai project, or for a project tag value such as a cost code, can still change even when its rows add up. No fixed date marks the month as final, so a timer can't set the flag either.

A safer design stores each month's report as it was received, requests that month again later, and compares the two sets of rows for changes. Reports grouped by project or project tag are in beta and available only to Claude Enterprise organizations with access to project tags.